Mei manages the office for a commercial cleaning business. Her MYOB list shows twelve customers who owe money, and she needs to know how a reminder can reach people when the list gives no way to contact them.

MYOB returns customer names and what they owe, with no email address or phone number attached. The invoice-chase skill in Anthropic's Small Business plugin deals with this gap by telling Claude to match each name to a contact in Gmail, Microsoft 365 or the CRM before drafting any reminder.

Some names may have no match. In that case the skill tells Claude to say so by name rather than quietly dropping those customers out of the run. Its own example of the wording is "three customers on the list have no email on file". Mei then knows which customers lack contact details.